**Rerunning `terraform apply` for customer-owned storage**

`terraform apply` creates the Google Cloud Storage bucket and grants for customer-owned storage in Enterprise Frontier Safeguards (beta), and running it again resolves two kinds of failure. In a new project where Google Cloud refuses a grant or the bucket, wait 10 minutes and then apply again. For a failed apply or a failed **Test setup** in the Claude Console that has no documented fix of its own, apply again from the same folder with the same values.